**How to set up Claude Code across an organization**

These steps are for an admin who is rolling out Claude Code, Anthropic's coding agent, to many developers. Some controls depend on the Claude Enterprise plan, and the steps say where.

1. **Decide who gets in.** Control access with SSO (single sign-on). On Enterprise, you can add role-based permissions, SCIM provisioning of accounts, tenant restrictions for personal accounts and IP allowlisting.

2. **Set organization-wide rules.** Server managed settings let you define tool permissions, file access and MCP (Model Context Protocol) servers for the whole organization from one admin panel. No MDM (mobile device management) is required. Developers can add rules of their own, but managed rules take precedence over them.

3. **Enforce the sandbox.** With the sandbox on, the operating system limits which files and sites Claude's commands can reach. Sandboxing is available on macOS, Linux and WSL2. Managed settings can enforce it, and they can enforce permissions and deny rules too.

4. **Write down your standards.** Deploy CLAUDE.md files to system directories for company-wide standards. For a single project, create a repository-specific CLAUDE.md file covering its architecture and contribution guidelines. Claude Code references these files automatically.

5. **Bound spending and model use.** On Enterprise, set spend limits for the organization, for groups or for individuals. The same plan lets you choose which models people can use and cap effort levels by role.

6. **Follow the results.** Contribution metrics, a beta feature, puts the team's usage patterns and productivity gains in a single dashboard, including pull requests and committed code written with Claude Code's help.